`external_storage.failed` and `external_storage.recovered` are the customer-owned storage events in Claude Platform organization webhooks (beta). Their prefix reflects the Admin API, which calls a bucket of this kind External Storage. Anthropic sends `external_storage.failed` when a bucket fails its daily check. After that event has been sent, a bucket that passes a check again triggers `external_storage.recovered`. Nothing but the daily check starts them, and no test event exists.